# Questions about a per-product cost review on Claude Enterprise

An administrator grouped the legacy report `GET /v1/organizations/analytics/cost_report` by `product` and found some figures surprising. The endpoint requires a Claude Enterprise plan and the `read:analytics` scope, and `GET /v1/organizations/analytics/cost` is recommended for new integrations.

**Why did `chat` and `cowork` shrink while people kept working?**
Members may have turned on Chat and Cowork unified, which brings Cowork's features into claude.ai chat. Their chat and Cowork usage is then reported as `chat_cowork_unified`. Filtering on that value is accepted only where the feature is available.

**Does `claude_meetings` capture everything spent on Claude Meetings?**
No. It represents work that Claude Meetings runs for the organization, as opposed to a user account, and some of that work is filed under `claude_code`. That includes work dating from before `claude_meetings` began to appear in the organization's reports. Other Claude Meetings usage is reported as a member's own usage, for example when Claude uses that member's connectors in a meeting.

**Why is `science` low when researchers use the Claude Science plugin?**
The `science` value stands for Claude Science, but plugin use in chat and Cowork can be reported under `chat`, `cowork` or `chat_cowork_unified`.

**Why are the latest buckets small for every product?**
Compare them with `data_refreshed_at`, the timestamp of the newest data refresh that the request reads. Buckets beyond it are incomplete, and setting `ending_at` to that value or earlier gives stable results. The first page determines the timestamp, and later pages return the same one unless the first was null. If it is null, no export covers any of the range yet and all `results` lists are empty.